Marcus sells commercial solar installations and has a LinkedIn Sales Navigator search in front of him that he isn't sure how to read. He also has to decide whom to approach next month and write a first message to them.

The linkedin-sales-navigator component of Khalid Saidi's Sales Navigator Guide, a plugin on the Claude marketplace, addresses all three needs. Its description instructs Claude to explain LinkedIn Sales Navigator from the author's paraphrased notes on its public help articles, dated 2026-11-05, and to "help the user plan prospecting, interpret results they share and draft outreach."

Two details matter for Marcus. The interpreting applies to results he shares, so he brings the search results into the conversation himself. The explanations rest on notes dated 2026-11-05, written by an author not affiliated with LinkedIn. He adds the plugin from claude.com/marketplace/plugins/guide-for-sales-navigator by selecting Add to Claude.